**`/ship` or `/steward` after a watch fails to start**

`/steward` starts a Claude Code watch, Claude's ongoing work on a pull request, with no second review, which makes it the usual command to type once you've fixed whatever kept the watch from starting. If the branch has no pull request, open one before using it. `/ship` is the right command in two cases instead: the message says to run `/ship` again, or your branch on GitHub has no pull request. With either command, repeat any base branch that you named earlier, as in:

```
/ship origin/develop
```